Six documentation paths are named among those crawled to validate the Android guidance in the partner-built Zoom plugin for Claude. Two concern the interface options, `default-ui` and `custom-ui`. The other four are `get-started`, `integrate`, `start-join-mtg-webinar` and `resource/error-codes`. This list appears under the heading Validation Snapshot in the Meeting SDK Android Guide, a file on Zoom Meeting SDK integration for Android in the anthropics/knowledge-work-plugins repository on GitHub.